Kwame trains new hires at an asset manager. One trainee, handed a crowded one-page company summary, asks where to look first to judge how expensive the stock is.

On an Equity Research Tear Sheet produced by the S&P Global plugin's tear-sheet skill (GitHub repository anthropics/financial-services), the answer is the Valuation Snapshot, which the skill calls the centerpiece of the equity tear sheet. It has this shape:

```
| Metric | Trailing | Forward (NTM) |
|---|---|---|
| P/E | | |
| EV/EBITDA | | |
| EV/Revenue | | |
| P/FCF | | |
| Dividend Yield | | |
```

EV stands for enterprise value and FCF for free cash flow. Trailing figures look back at reported results, while the Forward column uses NTM, the next twelve months. The trainee can read across each row to compare the two. The table is third in the sheet's priority order.